Every Monday, Priya's manager at an online furniture shop asks where shoppers drop off between viewing a sofa and paying for it. The standard screens in her analytics account do not show that path the way he wants it, and she rebuilds a spreadsheet by hand each week.

Automations.app's plugin Analytics & Search Console Skills, found in the Claude plugin marketplace, helps with this kind of reporting work. It is a set of 20 practical skills for Google Analytics 4 (GA4) and Google Search Console. Its listing says it builds four kinds of output: custom reports, Explorations, dashboards and ecommerce funnels. An ecommerce funnel matches the manager's question about the steps from viewing to paying, and a custom report or dashboard fits the recurring Monday request.